**Wrapping an Anthropic SDK call in your own span (TypeScript)**

*Can someone show actual code for putting an Anthropic TypeScript SDK call inside my own OpenTelemetry span? I'm sending a user message to a session.*

Get a tracer, start an active span, and await the SDK call inside the callback. This example assumes an existing Anthropic `client` and `session`, and it uses the beta sessions method `client.beta.sessions.events.send`:

```typescript
import { trace } from "@opentelemetry/api";

const tracer = trace.getTracer("my-service");

await tracer.startActiveSpan("summarize_issues", async (span) => {
  try {
    await client.beta.sessions.events.send(session.id, {
      events: [{ type: "user.message", content: [{ type: "text", text: "Summarize the open issues" }] }],
    });
  } finally {
    span.end();
  }
});
```

Calling `span.end()` in `finally` closes the span even if the call throws. Your `summarize_issues` span contains the SDK span, which in turn contains the API span.